Where does an agent session's content end up when the workspace has a customer-owned bucket? For Claude Managed Agents on Claude Platform, Anthropic stores each session's data, with prompts and responses included. That data falls outside the offering that provides customer-owned storage and review by the organization's own team, which is Enterprise Frontier Safeguards.